**Q: So I wrote a Slack notification tool for Anthropic's agent-sdk-workshop, and honestly it feels odd filed with the knowledge tools. Can it have a group of its own?**

A: It can have its own category. In `02-breakouts/_shared/tool_library.py`, create a new server with the Python Agent SDK's `create_sdk_mcp_server()` and put your `@tool` function in it. Then add a new key to the `TOOL_CATALOG` dict, mapped to that server and the list of its tool names:

```python
notifications_server = create_sdk_mcp_server(
    name="notifications", version="1.0.0",
    tools=[send_slack_message],
)

TOOL_CATALOG = {
    ...
    "notifications": (
        notifications_server,
        ["mcp__notifications__send_slack_message"],
    ),
}
```

The key, `notifications` here, is the category name and appears in the middle of each tool's full name. To use the category in a breakout, add `"notifications"` to `TOOL_CATEGORIES` in its `config.py` and re-run.